**Changing some settings of a registered identity provider in the Claude API**

An organization that has already registered an external OIDC identity provider can change its settings in place with a partial update. The request body may carry any of `name`, `issuer_url`, `jwks`, `check_jti`, `max_jwt_lifetime_seconds` or `jwks_polling_disabled`, and none of them is mandatory. The provider, called a federation issuer, is picked out by putting its ID in the URL path as `federation_issuer_id`. The Claude API operation that does this is the beta endpoint Update Federation Issuer, sent as a POST to `/v1/organizations/federation_issuers/{federation_issuer_id}`.